After an hour of hunting for a "what can Claude use in this channel" call, a developer at a translation agency is ready to give up. She wants to show project managers which connectors and repositories are tied to their Slack channel.

That call doesn't exist. In the Claude Tag API (beta, Claude Enterprise organizations only), access is grouped into Bundles, named sets such as connectors and repositories, and no endpoint lists the Bundles of one channel or workspace.

The route runs in the other direction. She calls List Bundles, then lists each Bundle's targets, which are its attachments to channels and workspaces. A Bundle is relevant when a target carries her channel's `slch_` ID or its workspace's `slws_` ID. The API leaves out Bundles that Claude Tag manages, such as one that it creates for a channel.